**Q: I'm browsing Anthropic's teacher skills on GitHub. Where do the instructions for adapting a history or civics lesson to different student levels live?**

They are in the anthropics/k12-teacher-skills repository, at `plugin/skills/k12-lesson-differentiation/references/social_studies.md`. That file, titled "Social Studies — differentiation pedagogy," is loaded by the `k12-lesson-differentiation` skill when the subject is social studies. The skill adapts an existing lesson into tiered versions for students below, at and above proficiency level. The social studies file tells Claude how to identify the lesson being adapted, how to ground it in standards, and which differentiation rules to apply. The repository holds the source code and evaluation framework for the agent skills included with Claude for Teachers.